A developer strips an ignored instruction from a Claude agent's cached prompt, reruns the eval and finds the cost unchanged. The outcome was predictable from the transcripts. An instruction the model disregards causes no extra actions, and its tokens cost almost nothing while they come from the cache, so there was no meaningful spending to remove. An engagement census, which tallies the artifacts an instruction demands minus the prompt's own copies of the marker, flags this case with a near-zero corrected count. Text in that state is called dead weight.